**Good news, my MCP deprecation SEP was accepted! Who updates the spec now, and what exactly changes?**

You do. As author of the Specification Enhancement Proposal (SEP), you edit the draft Model Context Protocol (MCP) specification in the SEP's pull request, and your sponsor verifies the edits before setting `final`. There are four:

- Add a `@deprecated` JSDoc tag to the feature's entry in `schema.ts`, referencing the deprecation SEP and the revision in which the deprecation takes effect.
- Add a deprecation notice with the same information to the feature's specification prose.
- Record the deprecation under the "Deprecated" heading in that revision's `changelog.mdx`.
- List the feature in the deprecated registry with its SEP, the revision in which it became Deprecated, its migration path, and its earliest removal.

The feature becomes Deprecated once that revision is released as Current.